**A linked `.gitconfig` that the sandbox cannot read**

A consultant keeps all his settings in a `dotfiles` folder and links them into place. Inside the sandbox on his Windows laptop, his linked `.cargo` folder works, but his linked `.gitconfig` cannot be read.

The Anthropic Sandbox Runtime's profile read grant (Windows alpha), which makes listed profile directories readable to sandboxed commands, does not follow links. Junctions, symbolic links and cloud-only (placeholder) directories are skipped and reported, and nothing is written through one. There is one exception: when a listed directory is itself a link into the profile, such as `.cargo` pointing at `dotfiles\.cargo`, the target is granted in its place, whatever it holds, and exclusions beneath it keep their denies.

A link anywhere else, like his `.gitconfig` or a linked `.cargo\config.toml`, leaves its target unreadable until he adds it:

```
srt-win profile grant --include <path>
```

The path is absolute or relative to the profile.